After a model refuses, someone has to send the request to a different model. On Claude Platform the API can do that work itself, within the original call, and the caller gets a single response back. Access is through a beta, turned on with the header `server-side-fallback-2026-07-01`. The retry does not guarantee an answer, since the response can still stop with `refusal`. Anthropic calls this feature server-side fallback.